**Where `OTEL_LOG_ASSISTANT_RESPONSES` is set for Claude Desktop on 3P**

`OTEL_LOG_ASSISTANT_RESPONSES`, the variable that redacts model responses in the OpenTelemetry export of Claude Desktop on third-party (3P) when its value is `0`, belongs in the highest-priority Claude Code managed settings on the device. A per-user Windows registry policy is not the place for it. Deploying it carries a risk: new Claude Code managed settings can replace Claude Desktop's policy, and that includes the sandbox. For that reason, administrators should add the variable by following Anthropic's documented procedure "Add a key to Claude Code managed settings". Redaction requires Claude Desktop 2.37337.1 or later.